**Non-root Claude Code self-hosted runner on Kubernetes, behind the Agent Proxy. What config?**

For the self-hosted Agent Proxy (public beta), add these to the runner's Dockerfile, after the lines that install the proxy's certificate authorities and before `ENTRYPOINT`. Leave `sudo` uninstalled.

```dockerfile
RUN useradd --create-home --uid 1000 --user-group claude \
 && install -d -o claude -g claude /workspace
USER 1000:1000
```

The pod template, or the Job your `spawn-runner` hook creates, gets:

```yaml
spec:
  automountServiceAccountToken: false
  securityContext:
    runAsNonRoot: true
    runAsUser: 1000
    runAsGroup: 1000
    fsGroup: 1000
    seccompProfile:
      type: RuntimeDefault
  containers:
    - name: runner
      securityContext:
        allowPrivilegeEscalation: false
        capabilities:
          drop: ["ALL"]
```

A Job also needs `backoffLimit: 0` and `restartPolicy: Never`, which stop Kubernetes from starting a runner a second time with the same secret.